**Once the Claude SDK tool runner is looping, what am I still allowed to adjust?**

The output token limit can be changed while the loop is running. The tool runner, a beta helper in Anthropic's SDKs that executes Claude's tool calls and manages the conversation, allows three further adjustments depending on which SDK you use: appending messages, retrying a turn, and editing a tool result before that result is first sent.

If the history has grown too long, compact the conversation to shorten it. Avoid rewriting content that the runner has already sent, since such edits can fail. In Go, for example, changing the token limit between `NextMessage(ctx)` calls is a single assignment that applies to the next request:

```go
runner.Params.MaxTokens = 2048
```